`x-mcp-header` marks a property in an MCP tool's schema so that its argument value is mirrored into an `Mcp-Param-` HTTP header on the Streamable HTTP transport; `"x-mcp-header": "Region"` yields `Mcp-Param-Region`. SEP-2243 (created 2026-02-04) says the client MUST omit that header in two situations: when the parameter is null, and when the parameter is not in the arguments at all. The null case looks like this:

```json
"region": null
```